**Q: I'm building some internal tooling and want it to pop open Claude Code inside VS Code without anyone clicking through menus. Is there a link or hook for that?**

There is a URI handler for it. Claude Code 2.1.72 added this one for VS Code:

```
vscode://anthropic.claude-code/open
```

It opens a new Claude Code tab programmatically. The handler accepts two query parameters, `prompt` and `session`, and both are optional, so your tooling can use the URI on its own or add either parameter. The change is listed among the VS Code items in the 2.1.72 changelog.